**Which library turns Claude's structured outputs JSON into my Java objects, and does it restrict how I declare classes?**

The Claude Java SDK uses Jackson Databind (`com.fasterxml.jackson.databind`) to deserialize JSON responses into instances of your schema class. That choice brings a rule about where the class lives: Jackson can't instantiate a non-static inner class. You have two valid options, a top-level class or a nested class marked `static`.

```java
public class Catalog {
    // works: static nested class
    static class BookList {
        public List<String> books;
    }
}
```

Without the `static` keyword, `BookList` would be a non-static inner class of `Catalog`, which Jackson couldn't create. Moving `BookList` out to the top level is the other fix.